# The Plugin Triangle in Claude for Legal

Anthropic's claude-for-legal repository contains three plugins that are designed to work together: product counsel, privacy, and AI governance. The AI Governance plugin's README calls the arrangement a "plugin triangle" and describes AI governance (`ai-governance-legal`) as the third leg.

The plugins connect through handoffs, in which one plugin notices that a matter needs another plugin's workflow. These handoffs are explicit. Each plugin flags when another is needed and states what question should be answered there.

Three handoffs are defined:

1. **From product counsel.** When this plugin detects that a launch has an AI component, it hands off to two AI governance commands. `/ai-governance-legal:use-case-triage` classifies the use case against the team's registry as approved, conditional or never. `/ai-governance-legal:aia-generation` runs an AI impact assessment (AIA).
2. **From privacy.** When the privacy plugin detects that an AI use case involves personal data, the handoff goes to `/privacy-legal:pia-generation`, if the plugin is installed.
3. **From AI governance.** When an impact assessment raises data protection issues, the AI governance plugin also hands off to `/privacy-legal:pia-generation`, again only if the plugin is installed.

Two of the three routes therefore end at the same privacy command, and both depend on installation.

A team that runs several plugins can avoid typing the same background more than once. The AI governance plugin keeps its practice profile, the record of the team's positions and house style, at `~/.claude/plugins/config/claude-for-legal/ai-governance-legal/CLAUDE.md`. By convention the first block of that file is the `## Company profile` section. Users of other `-counsel` plugins can copy that section across instead of re-entering the same context.

Every output from these plugins is a draft for attorney review, not a legal conclusion.